An application that already holds AWS credentials can authenticate its Claude requests with them. One that prefers a key needs it generated in the AWS Console, because looking for it in the Claude Console is the wrong place on this platform. In SDK code, the application uses a dedicated client, currently in beta, for example `anthropicaws.NewClient()` in Go or `Anthropic\Aws\Client` in PHP. These authentication options and separate client classes belong to Claude Platform on AWS.